**Q: If I asked something in a channel yesterday and nobody replied, my understanding is that the Slack plugin's standup treats it as a blocker even though I never said I was stuck. Correct?**

Yes. The `standup` command in the partner-built Slack plugin of anthropics/knowledge-work-plugins defines blockers in three ways: questions asked that went unanswered, issues raised, and explicit mentions of being stuck. An unanswered question qualifies on its own, so you do not need to have written that you were stuck. These items go under the `*Blockers:*` section of the update, which can read "None" instead. The command has Claude show you the standup for review, so you can edit out anything that isn't really a blocker.